**Advice column: a bench biologist with no AI background**

*"I run experiments in a life-sciences lab and have never really used AI. I keep re-explaining my project to Claude and re-pasting the same long funding-search prompt. Is there a course for someone like me?"*

Claude Academy has one, currently in beta, called AI Fluency for Scientists. It targets working life scientists, including bench, computational and clinical researchers, and assumes no AI experience.

Your first complaint is addressed by one of the things you build in it: a workspace where Claude already knows your research. The second is addressed by lesson 23, "Learn what a skill is." A skill is a folder of written instructions that Claude reads in full only when a job needs them. It saves you from finding and pasting the prompt each time, and it is a better home than your instructions in Settings, which go into every chat regardless of need.

You would also build an agent that finds new papers in your field and reports weekly, plus a benchmark of five tasks that reveals whether a new model does your work better. Along the way you practice handing off a whole workflow and testing whether to trust the outcome, requesting answers with code, assumptions and sources visible, and getting help analyzing sensitive data without sharing it.

Plan on about 3 hours, spread over 40 lessons of 2 to 7 minutes each. Most are exercises you carry out in Claude. The course awards no completion badge.